`anthropic-workspace-id`, the Claude API response header that holds the ID of the workspace a credential resolved to, is omitted in two situations. The first is a request that fails before authentication completes, such as one that returns a 401 error. The second is a credential that does not resolve to a workspace, as happens on Admin API requests.